A `cmek_preserve` event, which Claude Platform's Access Transparency writes to the Compliance API Activity Feed when Anthropic preserves content, has the same fields as an `anthropic_access` event, the record of a human view by Anthropic personnel. Only the event type differs, so a parser built for one handles the other. In a preservation event, `accessed_at` gives the time of preservation.

```json
{
  "id": "activity_01AbCdEfGhJkMnPqRsTuVwXy",
  "type": "cmek_preserve",
  "created_at": "2026-07-02T09:41:53.204118Z",
  "accessed_at": "2026-07-02T09:41:50.118764Z",
  "organization_id": "org_0123456789abcdefghijklmn",
  "actor": { "type": "anthropic_actor", "email_address": null },
  "resource_details": { "type": "message", "id": "msg_0ExampleExampleExample" },
  "accessor_department": "Safeguards",
  "reason_code": "policy_violation_investigation",
  "organization_uuid": "00000000-1111-2222-3333-444444444444",
  "transparency_log_leaf_index": 57
}
```